# Location, reach and secrets: separate questions in Claude Managed Agents

Claude Managed Agents (beta) divides an agent's work into parts, and each part has its own control. Setting one does not stand in for another.

*Where does the model run?* Inference geography, the platform's data residency control, is pinned by `model.inference_geo` on the agent, the stored configuration that sessions (individual runs) reference. One session may override the value, and the setting is subject to a roster uniformity rule.

*Where do the tools run?* The agent loop lives on Anthropic's orchestration layer, while bash commands, file operations and code execute in a per-session container. To have tools execute in your own infrastructure or VPC, choose a self-hosted sandbox with `config:{type:"self_hosted"}`, provide `ANTHROPIC_ENVIRONMENT_KEY`, and launch the worker using `EnvironmentWorker.run()` or `ant beta:worker poll`. If sessions use memory stores, the SDK worker keeps a synced local copy.

*What can the web tools reach?* For `web_search` and `web_fetch`, the toolset `configs` entry accepts `allowed_domains` or `blocked_domains`. An environment with `limited` networking imposes its `allowed_hosts` on both tools in addition.

*Where do secrets stay?* Vaults hold credentials of three types: `mcp_oauth`, `static_bearer` and `environment_variable`. The third serves a CLI or non-MCP API that needs a secret, and its value is substituted at egress, meaning as the request leaves.

The answer to the second question affects the fourth. On a self-hosted sandbox the `environment_variable` credential doesn't fit, and the alternative is a custom tool that keeps the secret on the host side.